**When the channel lacks a tool that you have**

Sofia, an account executive, is working with Claude in her team's Slack channel. She needs something from a tool that she connected to her own claude.ai account, but the admin never connected it to the channel. Her habit has been to look the information up herself and paste it in.

Claude Tag can use her personal connectors right there. In a channel, Claude normally acts with service-account credentials that an admin set for that channel. It can also draw on a person's personal connectors in the channel, under two conditions: the task is that person's own, and the person has allowed it. Without Sofia's approval, Claude does not use them.

She has a second route as well. A one-to-one Claude Tag DM runs on her own claude.ai account, where her personal connectors apply.